`permission_error` (403), `not_found_error` (404) and `invalid_request_error` (400) each cover a different access problem on the Claude API. The 403 reports an operation that the credential's organization or workspace is not allowed to perform. The 404 is the normal response for a model that the organization cannot use. The 400 is returned when the `anthropic-beta` header carries a value that the organization is not enabled for. A handler watching for 403 alone misses the other two.